**Q: Follow-up turn in an existing Claude Managed Agents session: my habit is to get the listener running, then post the user's text. Safe with the Python reference custom tool loop?**

That order is a pitfall here. When the reference custom tool loop starts, it reads the session history, and it ends at once if the last turn there is over. In your case the previous turn has finished, so a loop started early exits before the new message goes out, and it isn't there to answer the agent's custom tool calls.

Send the `user.message` event first, then start the loop. Your habit is correct for a different pattern: the simple streaming loop, built on `client.beta.sessions.events.stream(session.id)`, needs the stream opened before you send the `user.message`.